A seismology lab's agent picks points on dense waveform plots in a desktop viewer shown on a very large display. Its developer is drafting two helpers: one to convert click positions after each close-up view, and none for image size, on the guess that the API will shrink big captures.

With the computer toolset (`computer_toolset_20260801`), the current form of computer use, the plan should be reversed. After a `zoom` call, coordinates from a model such as Claude Sonnet 5.6 remain in the pixel space of the full screenshots the application returns. A following `left_click` refers to the full screenshot, so no conversion from the close-up is needed.

Image size is the application's job. Screenshots must already fit the model's image limits when sent, and if the developer scales them down, coordinates refer to the scaled screenshots.